**What research subagents receive and return**

Markdown files in `<workdir>/waypoints/`, for example `research-level1-[target].md`, are what each research subagent produces. Every file closes with an `## Anomalies` section containing `anomaly_flags`, and the subagent also lists PDFs worth downloading. To do the work, subagents are handed the real competitor list rather than placeholders, the profile of the subject asset, the sources they should use and the content of `references/00-research-standards.md`; one of them researches the subject asset itself. Claude is given these instructions by the asset-comps skill in Anthropic's anthropics/life-sciences repository.